A law student who wants to revise a single part of their practice profile in the law-student plugin from Anthropic's claude-for-legal repository has two routes. One is to open the config file that holds the profile and edit it by hand. The other is to be re-interviewed on that part alone by passing a section to the `--redo` flag of the cold-start-interview skill:

```
/law-student:cold-start-interview --redo <section>
```